**Q: Our Claude agent fills out its task checklist first and asks the advisor afterward. Does Anthropic's suggested prompt fix that ordering for us?**

Only partly. With the advisor tool (beta), a stronger advisor model gives your executor model a plan, and that plan should funnel into any planner-like tool the agent exposes, such as a todo list tool. The advisor call therefore belongs before those tools. The suggested system prompt reinforces calling early, but you add the funnel-in sentence that points at your own planner tools. For a custom tool that you named `todo_list`, it might read:

```text
Call advisor before using todo_list, and build your list from the advisor's plan.
```

Keep Anthropic's suggested blocks ahead of this sentence, because they are meant to precede any other mention of the advisor.